**Q: Which activity shows that a telemetry destination was deleted?**

That is `platform_telemetry_destination_deleted` in the Claude Compliance API activity feed. It records that a telemetry destination was deleted, and `telemetry_destination_id` identifies which one with a tagged ID such as `"tdst_01HX..."`. Filter for it like this:

```http
GET /v1/compliance/activities?activity_types[]=platform_telemetry_destination_deleted
```

Besides the ID, the activity carries an `actor` and the optional `id`, `created_at`, `organization_id` and `organization_uuid` fields. Its fields don't include the endpoint URL, so match the ID to the `platform_telemetry_destination_created` activity to see where the destination pointed when it was registered. Deletion is distinct from `platform_telemetry_destination_auto_disabled`, which means the destination was disabled after failed deliveries and an administrator can enable it again.